An operations lead at an energy utility is partway through configuring a regulatory monitor when he is asked where the company's policies are stored. He doesn't have the folder location handy, and he worries the next questions will pile up while he hunts for it.

The cold-start-interview skill in Anthropic's regulatory-legal plugin tells Claude to pause for answers that need more than a quick tap. Claude says plainly, "This one needs a typed answer — I'll wait," and does not queue the next question until he responds. For uploads or path pointers, such as a policy folder, an existing watchlist or feed URLs, he has three options: paste the contents, share a file path, or say "skip for now." If he skips, Claude flags the gap in his configuration so he can fill it later.